An operating partner has spent two weeks with the management of a logistics company her fund may acquire. The deal team asks which of her forecasts they need to estimate what the business will be worth when it is sold again.

The returns-analysis skill in Anthropic's anthropics/financial-services repository tells Claude to gather two groups of inputs on this, by asking or by extracting them from prior analysis.

Five operating assumptions are listed: annual revenue growth rate, the EBITDA margin trajectory, capex (capital expenditure) as a percentage of revenue, working capital changes, and the debt paydown schedule.

Three exit inputs follow: the hold period in years, the exit multiple expressed as EV / EBITDA (enterprise value over EBITDA), and exit EBITDA. She does not need to guess that last figure separately, because the skill has exit EBITDA calculated from the growth assumptions.